**Q: I have an executable called `mcp-server` and want a quick smoke test: ask Claude what tools it sees. Minimal Python?**

Launch it over stdio with the MCP SDK, then hand the converted tools to the Anthropic Python SDK's tool runner. Install `pip install "anthropic[mcp]"` first (Python 3.10 or later).

```python
from anthropic.lib.tools.mcp import async_mcp_tool
from mcp import ClientSession
from mcp.client.stdio import StdioServerParameters, stdio_client

client = AsyncAnthropic()


async def main() -> None:
    async with stdio_client(StdioServerParameters(command="mcp-server")) as (read, write):
        async with ClientSession(read, write) as mcp_client:
            await mcp_client.initialize()
            tools_result = await mcp_client.list_tools()
            runner = client.beta.messages.tool_runner(
                model="claude-opus-5-6",
                max_tokens=1024,
                messages=[
                    {"role": "user", "content": "What tools do you have available?"},
                ],
                tools=[async_mcp_tool(tool, mcp_client) for tool in tools_result.tools],
            )
            final_message = await runner.until_done()
            print(final_message)


asyncio.run(main())
```

Everything from `initialize()` through `until_done()` stays inside both `async with` blocks. The runner executes any Model Context Protocol (MCP) tool calls automatically.